**Questions from an eval owner who has just received an audit**

An eval (a set of test cases, a harness that runs them and a grader that scores them) tells a team building on the Claude API which model, prompt or configuration performs better. A health audit checks that the eval itself is sound before anyone trusts its numbers. Owners who receive an audit report often ask the following.

*Is the report a grade on my work?*
No. Whoever built the eval nearly always knows things the auditor does not: a limit they had to work within, a date they had to hit, a trade-off they accepted on purpose. A choice that looks odd from outside may be justified by that background. The report exists to point at places that deserve another look.

*Do I have to make the recommended changes?*
The decision is yours. A good finding gives you what you need to make it: the thing the auditor observed, the reason it could matter, and a single concrete change. The wording is suggestive, for example "you might consider..." or "something worth looking at is...", rather than "this is wrong."

*The report has only four items. Did the auditor stop early?*
A short report is intended. It covers the few findings that bear on the decision you are making, such as whether to switch prompts. A catalogue of every way the eval falls short of an ideal one would hide those few among many minor remarks.

*The report says nothing is wrong. Should I ask for a harder look?*
A clean result is legitimate. An auditor who finds the eval in good order should say so plainly and should not invent concerns to fill the page.